**Telling a participant apart from the background in raw Zoom video**

Removing a background from a meeting frame requires knowing which parts belong to the person. A value of 255 (white) means the participant's body, a value of 0 (black) means background that should go, and the grays are for blending the edges. This grayscale mask is the alpha buffer that the Zoom Windows Meeting SDK supplies in alpha channel mode, which a meeting host with a raw streaming token can enable. The encoding is described in the Zoom plugin's raw video capture guide in Anthropic's knowledge-work-plugins repository.